# Exercise: predict what this Claude Platform on AWS policy permits

Claude Platform on AWS authorizes calls to the Claude API with AWS IAM. The policy below is attached to a principal that signs requests with SigV4. Read it, then answer the questions.

```json
{
  "Version": "2012-10-17",
  "Statement": [
    {
      "Effect": "Allow",
      "Action": [
        "aws-external-anthropic:CreateInference",
        "aws-external-anthropic:CountTokens",
        "aws-external-anthropic:GetModel",
        "aws-external-anthropic:ListModels",
        "aws-external-anthropic:GetWorkspace"
      ],
      "Resource": "arn:aws:aws-external-anthropic:*:*:workspace/*"
    },
    {
      "Effect": "Allow",
      "Action": ["aws-external-anthropic:ListWorkspaces", "sts:TagGetWebIdentityToken"],
      "Resource": "*"
    },
    {
      "Effect": "Allow",
      "Action": "sts:GetWebIdentityToken",
      "Resource": "*",
      "Condition": {
        "ForAnyValue:StringEquals": {
          "sts:IdentityTokenAudience": [
            "https://api.anthropic.com",
            "https://platform.claude.com"
          ]
        },
        "StringEquals": {
          "aws:CalledViaLast": "aws-external-anthropic.amazonaws.com"
        }
      }
    },
    {
      "Effect": "Deny",
      "Action": [
        "aws-external-anthropic:CreateBatchInference",
        "aws-external-anthropic:GetBatchInference",
        "aws-external-anthropic:ListBatchInferences"
      ],
      "Resource": "*"
    }
  ]
}
```

1. What is the overall effect?
2. Can the principal download the results of an existing batch?
3. Could `ListWorkspaces` move into the first statement?
4. When does the third statement allow a token request?

**Answers**

1. Real-time inference, token counting and model and workspace lookups are allowed. Batch processing is blocked by the final statement.
2. No. No results-specific action appears in the Deny list, and none is needed, because `GetBatchInference` governs the batch results route as well as the batch metadata route.
3. It would not work there. `ListWorkspaces` is scoped to the account, and a workspace ARN does nothing for an account-scoped action. Its place is an Allow statement on `"*"`.
4. Only when two tests pass together. `aws:CalledViaLast` must show that the platform's gateway made the STS call, and `sts:IdentityTokenAudience` must name `https://api.anthropic.com` or `https://platform.claude.com`. The managed policies `AnthropicFullAccess`, `AnthropicLimitedAccess` and `AnthropicReadOnlyAccess` restrict the action the same way.